`server.trustedCA.configMapName` names the ConfigMap whose `ca.pem` lets self-hosted Claude Managed Agents on Kubernetes trust your own certificate authority. If the value is set, add your certificate to that ConfigMap's `ca.pem`, because other connections can use it. If it isn't set, create a ConfigMap and set the value to `cma-trusted-ca`:

```bash
kubectl -n cma-server create configmap cma-trusted-ca --from-file=ca.pem
```

Restart the server after either change.